**Reasoning and reply run together in my streamed output**

*With summarized thinking on Claude Opus 5.6, my Python log is one unbroken blob. Do I have to scan the text to guess where the answer starts?*

No guessing is needed, because the stream marks each new block. A `content_block_start` event fires when a content block begins, and `event.content_block.type` says what kind it is. Print a header there:

```python
with client.messages.stream(
    model="claude-opus-5-6",
    max_tokens=64000,
    thinking={"type": "adaptive", "display": "summarized"},
    messages=[{"role": "user", "content": "Check this proof"}]
) as stream:
    for event in stream:
        if event.type == "content_block_start":
            if event.content_block.type == "thinking":
                print("\n[Thinking...]")
            elif event.content_block.type == "text":
                print("\n[Response:]")
```

Add this branch beside your existing `content_block_delta` printing in the Anthropic Python SDK loop. On Claude Opus 5.6 and Claude Sonnet 5.6, the summary text arrives only when its thinking block finishes.